**Q: Is there a built-in way for a TypeScript Agent SDK session to work with the docs in a claude.ai Project, including changing them?**

Yes, the `Projects` tool (input type `ProjectsInput`) reads and writes the claude.ai Project attached to the session. Every call must include `method`, which selects one of five operations:

- `project_info` returns the project's metadata and doc list.
- `project_read` reads a single doc by `path`.
- `project_search` queries the knowledge base.
- `project_write` creates a doc or replaces an existing one.
- `project_delete` deletes the doc at `path`.

```json
{ "method": "project_read", "path": "style-guide.md" }
```

All other fields in the type are optional, and which ones apply depends on the method.